**I've got months of conversations with Claude Sonnet 4.6 on my Max plan, and a friend told me they'll all be wiped once the model disappears from the picker. Is she right?**

She's mistaken. Anthropic's changelog entry of November 24, 2026 said plainly that "Nothing is deleted" when Claude Sonnet 4.6 leaves the model selector on December 8, 2026. What changes is the model behind those conversations. From that day, Sonnet 4.6 chats would start moving to Claude Sonnet 5.5 or to your default model as you continue them. Anthropic added one caveat: some chats, tasks, and scheduled tasks would not switch by themselves, and for that reason it advised picking Sonnet 5.5 in each one before December 8.